# External Key Configs in the Claude API

The Claude API groups its External Keys endpoints under one base path, `/v1/organizations/external_keys`. The resource managed there is the external key config, and an organization has six operations available for it: create, list, get, update, delete and validate.

A config comes into existence through Create External Key, which is a **POST** request to `/v1/organizations/external_keys`. The config that results is owned by the organization of the caller who sent the request.

Two operations read configs back. List External Keys sends **GET** to the same base path, `/v1/organizations/external_keys`, and lists the external key configs in the caller's organization. Get External Key adds an identifier to the path, **GET** `/v1/organizations/external_keys/{external_key_id}`, and retrieves one config in the caller's organization by its ID. The base path therefore serves two purposes that depend on the HTTP method: POST creates a config, and GET lists the existing ones.

Validate External Key has the longest path of the six. It is a **POST** request to `/v1/organizations/external_keys/{external_key_id}/validate`, and it validates the named config against the customer's KMS (key management service).

The four requests described here, written out together:

```
POST /v1/organizations/external_keys
GET  /v1/organizations/external_keys
GET  /v1/organizations/external_keys/{external_key_id}
POST /v1/organizations/external_keys/{external_key_id}/validate
```

Update and delete, the remaining two operations, complete the set of six.